**Sandboxing shell commands to chosen folders**

Shell commands in a Claude Desktop on 3P Code session can be placed in a filesystem sandbox that the app supplies as managed policy. Not all devices run that sandbox, and it never encloses hooks, local MCP servers, mods, or other processes. A separate Claude Code policy may replace the sandbox policy, but the folder roots still arrive at launch as `additionalDirectories`, independent of which managed settings win. Both results come from the `allowedWorkspaceFolders` key.